The entity-compliance skill in the corporate-legal plugin (`anthropics/claude-for-legal`) gives non-lawyers a reason for its filing gate, the check that asks about attorney review before a filing is recorded. According to the skill, filing a Statement of Information, annual report or franchise tax return with a Secretary of State has legal consequences. The filing is a formal representation from the entity, it carries fees, and missed or incorrect filings can cause loss of good standing or franchise-tax defaults.